A business student is preparing a presentation on large consumer companies that are bringing AI into daily work, and she wants a beauty company big enough to make an interesting example. L'Oréal fits. A Claude Platform customer case study on conversational analytics, meaning tools that answer data questions asked in ordinary language, describes L'Oréal as the world's largest cosmetics and beauty company. According to that case study, it operates in over 150 countries and holds a portfolio of 37+ international brands across four categories: skincare, haircare, makeup and fragrance. For her slide on strategy, she can note that L'Oréal is positioning itself as a "Beauty Tech" leader, which it does by combining research and innovation with AI, data and digital capabilities.